**Q: Claude fetched a single academic PDF and the request used well over 100,000 tokens. Is that a bug, and is there a setting for it?**

That's a normal size for such a file. With Claude's web fetch tool, a 500 kB research paper PDF comes to about 125,000 tokens. The tool has no usage fee on the Claude API, but fetched content that enters the conversation context is billed at standard token rates, so a large document can consume far more tokens than you intended.

The setting you want is the `max_content_tokens` parameter. Give it a limit that fits your use case and your budget, and it protects you against accidentally fetching content large enough to burn excessive tokens.